`client.messages.create` in the Anthropic Python SDK takes a role prompt, a description of the part Claude should play, through its `system` argument. The user turn goes in a different argument, the `messages` list. This call gives Claude Opus 5.6 (`claude-opus-5-6`) a coding role, sets `max_tokens` to 1024, and prints the reply from `message.content`.

```python
import anthropic

client = anthropic.Anthropic()

message = client.messages.create(
    model="claude-opus-5-6",
    max_tokens=1024,
    system="You are a helpful coding assistant specializing in Python.",
    messages=[
        {"role": "user", "content": "How do I sort a list of dictionaries by key?"}
    ],
)

print(message.content)
```